An engineering manager is deciding whether a recorded session is worth showing at her team's next meeting. Her developers already have established ways of working, and they want to see a coding agent handle real code before changing any habits. She needs to know what the recording contains.

Anthropic lists three topics for its on-demand webinar "Claude Code Live: Origin story, live demos, & best practices." One is the origin story and development process behind Claude Code. Another is best practices for integrating Claude Code into existing development workflows, which speaks to her team's settled routines. The third is a live demonstration showing Claude Code working with real-world codebases, the part her developers asked for. Anthropic's Cat Wu, Boris Cherny and Cal Rueb are the featured speakers in this technical session.